**Q: A streaming request failed, Claude Code tried again without streaming, and that second request came back with a success status. Yet my turn still ended in an error. How can a success be a failure?**

A success status doesn't guarantee a usable body. When a non-streaming retry of a failed streaming request gets a success status but the body holds no Claude API message, Claude Code has no response from Claude to work with. It ends the turn with that error, which is about the missing Claude API message in the body.

Claude Code makes no further attempts in this case. It's one of the failures that Claude Code doesn't retry, unlike transient failures such as a server error that arrives before any of Claude's response has streamed.